**Q: Reports always tell me to "keep an eye on cash flow," which helps nobody. Does Business Pulse give a real next step?**

That is the purpose of its "#1 Priority" part. The business-pulse output template in Anthropic's Small Business plugin asks for one specific thing to act on today, naming amounts, people and deadlines. It rules out vague advice such as "review cash flow" and gives this example of what to say instead: "The USD 4,200 invoice from Acme Corp is 23 days overdue. Call Sarah Chen at 415-555-0192 today." The priority comes near the end of the report, after the Watch List and before the Appendix.